Editors at a comic-book studio add items to an agent's working session and remove them when a chapter changes. Removal keeps being denied, even though the developer granted `DeleteSession` for exactly that purpose.

The items are session resources in Claude Managed Agents. On Claude Platform on AWS, removing one is authorized as an update to the session:

```text
GET    /v1/sessions/{id}/resources        GetSession
GET    /v1/sessions/{id}/resources/{id}   GetSession
POST   /v1/sessions/{id}/resources        UpdateSession
POST   /v1/sessions/{id}/resources/{id}   UpdateSession
DELETE /v1/sessions/{id}/resources/{id}   UpdateSession
```

`DeleteSession` is the IAM action for `DELETE /v1/sessions/{id}`, the session itself, and it does not reach the resource route. The developer should replace it with `UpdateSession`, which authorizes both `POST` routes and the `DELETE`. Keeping `GetSession` in the policy lets the editors' screen list the resources and open a single one.